Suppose an active security risk comes to light in a Model Context Protocol (MCP) feature whose deprecation SEP (Specification Enhancement Proposal) has already reached Final. Reducing the twelve-month window still needs the Core Maintainers to approve under the governance decision process, and that approval is then recorded in a brief new proposal that references the original. This follow-up is the expedited-removal SEP. When the deprecation SEP is not yet Final, the approval is recorded in that SEP itself.